**Stream audio methods (Zoom Video SDK for Web)**

`startAudio(options?)` and `stopAudio()` start and stop audio on `Stream`, the media object of the Zoom Video SDK for Web. `muteAudio(userId?)` and `unmuteAudio(userId?)` mute and unmute, each with an optional user ID, and `isAudioMuted(userId?)` returns a boolean. `muteAllAudio()` and `unmuteAllAudio()` act on everyone and are marked as host methods.

```typescript
stream.startAudio();
stream.muteAudio();
const muted = stream.isAudioMuted(); // boolean
stream.unmuteAudio();
stream.stopAudio();
```